Netlify Enterprise, a deployment platform for apps built with Claude, is available through the Claude Marketplace. An organization that has an existing Anthropic commitment can apply that commitment to the purchase. The listing also invites organizations to contact the team to find the right buying path for them.